Keeping nodes on top of the lines that connect them is a matter of drawing order on a canvas. After wiping the surface, a concept-map playground paints the edges and leaves the nodes for last:

```javascript
function draw() {
  ctx.clearRect(0, 0, W, H);
  edges.forEach(e => drawEdge(e));  // edges first, under nodes
  nodes.forEach(n => drawNode(n));  // nodes on top
}
```

This `draw()` function is the sample given in the concept-map template, which ships with the playground skill in Anthropic's Playground plugin.